**Reading the conditions on cloud-client limits in the Anthropic PHP SDK**

The limits of the cloud clients in Anthropic's official PHP SDK each depend on something different: the SDK version, the model, or the two combined. Knowing which variable governs a limit tells a developer what can be changed to get around it.

*A limit tied to the SDK version.* For structured output, the SDK offers helper classes called `StructuredOutputModel`. The Amazon Bedrock client (`Anthropic\Bedrock\MantleClient`) and the Microsoft Foundry client (`Foundry\Client`) do not take them through at least version 1.22.0. Structured output on those two clients is requested with a raw schema. The wording "at least" matters, because 1.22.0 marks how far the limit is known to extend and promises nothing about the release after it.

*A limit tied to the model.* `MantleClient` does not have Claude Opus 5.6, Claude Sonnet 5.6, Claude Fable 5.2 or Claude Mythos 5.2. Code on that client needs a model outside this group of four.

*A limit tied to both.* SDK 1.0.0 and every later release send API version `2026-10-21`. Bedrock accepts it only when the model is Claude 4.7 or later, so a model older than Claude 4.7 calls for the 0.x line of the package:

```bash
composer require "anthropic-ai/sdk:^0.61"
```

Consider a recipe site that wants ingredient lists in a fixed structure and runs on Bedrock. Claude Opus 5.6 is not an option through `MantleClient`. Claude Opus 5.5 is newer than Claude 4.7, so it needs no pin to 0.x, and the ingredient structure goes in as a raw schema.